**Q: With the Intralinks DealCentre AI connector, can Claude find its way around a data room, or do I have to point it at each file myself?**

Claude can navigate. The Intralinks DealCentre AI MCP (Model Context Protocol) server, listed on the Claude marketplace, works at two levels here. At the deal level, it lets Claude list a user's deal records and inspect them. Inside a deal, it lets Claude browse the data room's folder structure and also search it. A data room is where the documents for a deal, such as an M&A (mergers and acquisitions) transaction, are held. According to the listing, what comes back is limited to documents that the authenticated user is already permissioned to see in DealCentre.